**Connector blocking and plugin MCP servers in Claude Code**

Blocking a connector for Claude Code has a gap: it does not block a plugin that ships its own MCP server for the same service. Such a plugin is unaffected by the connector block. An administrator setting up a HIPAA-ready organization closes this gap by restricting MCP servers in the managed settings that are installed on each developer's computer.